*Our onboarding tells users to start small with the Claude Sonnet 5 coding agent and add requirements as they go, because short messages are cheaper. Good advice?*

It tends to work against you. With Claude Sonnet 5, ambiguous or underspecified prompts that get clarified progressively over several user turns tend to lower token efficiency, and sometimes performance as well. Encourage users to put three things into the first human turn: the task, the intent behind it, and the relevant constraints. Compare "fix the export" with "fix the CSV export so empty rows are skipped, because the importer rejects them; keep the column order unchanged." A clear, accurate, well-specified opening like the second can help maximize the model's autonomy and intelligence while minimizing the extra tokens spent after user turns.